Certain Claude for M365 span attributes reach a collector under two conditions together: an administrator-managed settings document delivered that OpenTelemetry collector, and the administrator chose the category to which the attribute belongs. The span reference marks these "managed settings document only". Attributes that hold data generated by users, for example the prompt in `user.message`, bear a different mark, "content".